`agents/financial-assistant.md` and `environments/financial-assistant.yaml` define the Claude Managed Agent and its container in the copilot-kit-ag-ui quickstart, as files for the `ant apply` command. In the agent file, the frontmatter is the configuration and the prose is the system prompt. The function `loadAgentIds()` in `server/src/resources.ts` reads the agent, with its version, and the environment from `claude-lock.json`. When that lockfile is absent, it uses three environment variables instead:

```
ANTHROPIC_ENVIRONMENT_ID
ANTHROPIC_AGENT_ID
ANTHROPIC_AGENT_VERSION
```